A developer is building a recipe-planning chat and wants the Claude API to explain prompt cache misses by comparing each request with the one before. The opening message poses a puzzle, since a new conversation has no earlier response to point to.

Cache diagnostics handles this with a null value. On the first turn, the request opts in without a prior message by including:

```json
"diagnostics": {"previous_message_id": null}
```

In the Python SDK, the same thing is written with `None`. From the second turn on, the value is the `id` of the previous response:

```python
# first turn
diagnostics={"previous_message_id": None}
# next turn, where r1 is the first response
diagnostics={"previous_message_id": r1.id}
```

Sending the object on turn one matters because the API stores a comparison fingerprint only for requests that include `diagnostics`. Skipping it would leave turn two with no stored fingerprint to match.